Before money is spent timing a Claude API application, the person paying should be able to see what is about to happen. Four questions need answers. What is being run? How many requests will be sent? About how much time will it take? Which credential variable and base URL will the requests use? The last answer is checked against the application's own config or code. All four fit in a single line, the statement that specifies a billed latency run.